"Just do ten rounds," a developer says about tuning his board-game rules assistant, which answers players' questions through the Claude API. He pictures a short wait and has never worked out how long scoring the whole test set takes.

The `/claude-api hillclimb` workflow, a loop that changes the app and reruns a fixed eval each round, puts that figure in front of him before asking for a round count. One pass over the full set is N cases times R repetitions per case on the chosen model, and the question states roughly how many minutes the pass takes.

His set has 120 questions run 3 times each, so a pass is 360 runs. If a pass takes about 25 minutes, ten rounds need more than four hours of eval time, and he can now decide whether ten is the number he wants.